`is_error: true` turns an ordinary Claude API `tool_result` block, the block that returns a tool's output, into a failure report. Everything else keeps its shape: the type is still `tool_result`, `tool_use_id` still points at the call, and `content` holds the error message in place of the normal output. The two Python forms side by side, for a `tool_use` block named `block`:

```python
# Success
{"type": "tool_result", "tool_use_id": block.id, "content": json.dumps(result)}

# Failure
{"type": "tool_result", "tool_use_id": block.id, "content": str(exc), "is_error": True}
```

In the failure form, `exc` is the exception that the tool raised.